**Q: I always thought Claude Code hooks could only react after the fact. Is there any way to stop a tool call before it goes through?**

There is. A hook is a command that Claude Code runs at a set event, and hooks on the `PreToolUse` event can block a tool call before it executes.

When Claude is about to use a tool, your hook command receives the tool name and the tool's input as JSON on stdin. Your script can inspect that data and decide what to do. It reports the decision through its exit code: `0` lets the call proceed, `2` blocks it, and any other code counts as a non-blocking error that is shown to you without stopping the call.